Hobby beekeepers ask a hive-care app about mite treatments, and a few of those questions get declined. The developer has heard that the Claude API can try another model automatically and wants to know what to change in the Python call.

The feature is server-side fallback, a beta on the Messages API, and a request opts in with two additions. One is the `fallbacks` field. The other is the `server-side-fallback-2026-07-01` beta, which has to be sent with each request, not once per app. In the Python SDK the call goes through `client.beta.messages.create`:

```python
client = anthropic.Anthropic()

response = client.beta.messages.create(
    model="claude-opus-5-6",
    max_tokens=1024,
    fallbacks="default",
    messages=[{"role": "user", "content": "How do I treat varroa mites?"}],
    betas=["server-side-fallback-2026-07-01"],
)
```

Later requests in the same conversation keep both the beta and `fallbacks`. The value `"default"` retries on the model Anthropic recommends for the refusal's category.